When the Access Transparency transparency log (beta) is temporarily unavailable, back off and retry, since that is what `503` asks for. When you exceed the Compliance API rate limit, which these endpoints share for each parent organization, follow `retry-after` on the `429`. A misspelled or unknown query parameter, or an invalid parameter value, yields `400`. So does a key that covers the whole parent organization if only your organization, not the parent, has the Compliance API enabled. Parse each failure as the standard Compliance API JSON error envelope, which all six endpoints use, the text and binary ones included.